# Questions and answers: large data in an MCP App

These answers concern MCP Apps, the interfaces that Claude renders for MCP tool calls, running in claude.ai and Claude Desktop.

**My build-log viewer renders for short runs and not for long ones. Why?**
The long runs may push the tool result past approximately 150,000 characters. Above that size, and with Claude's code execution sandbox active, the result is stored on the sandbox filesystem. The app receives only a pointer to that file, so it lacks the structured content it needs and never hydrates.

**What should the first tool result contain instead of the full log?**
Return an identifier or a preview for each log, and offer a separate tool that retrieves the complete text when someone needs it. The same advice covers other large blobs, including full document text and base64-encoded images.

**My results are many small rows rather than a few big blobs. What then?**
Paginate them. Send a summary or the first page in the initial result, and let the user request more through follow-up interactions.

**Can the widget load more data by itself?**
Yes. App-initiated tool calls let the widget fetch additional data from within the app as the user explores. A list view can load the details of an item when the user opens it, instead of receiving every detail upfront.

**Do these techniques raise the threshold?**
They work by keeping the initial payload below it, so the result is passed inline to the conversation and the app gets its structured content.